**Engineering wants an instant redirect and marketing wants a welcome screen when someone picks Continue with Claude for our connector. Who's right?**

Both designs are allowed. When Claude's request reaches your authorization server with `idp_hint=claude` and the person is logged out of your product, you can send them directly to Claude's approval page, or first show an optional Continue with Claude page if you want them to see your site. One rule applies to either choice: act on `idp_hint=claude` a single time for each request you've saved. That limit keeps the person from getting trapped in a redirect loop. Signing in with Claude is prerelease Beta Service software, so endpoints, parameters and behavior can change, and it might not suit production use.